Subagents and workflow-run threads follow the same non-blocking tool behavior as the primary thread in a Claude Managed Agents session, whereas an advisor's thread and an outcome evaluation's thread do not. One session-level setting, `async_tools`, draws that line. Because the covered threads send their waiting calls to the session stream as they occur, a client reading that stream should expect calls from subagents and workflow runs as well as from the primary thread.